Watching a background command's output as it ran became possible in Claude Desktop Code sessions on 2026-06-11. Starting with v1.12603.1, a Bash row in the Background tasks panel opened to reveal its output, with a live tail during execution. For getting to the Tasks panel from the activity indicator, the same version supplied a new control, the running-tasks button.